A developer whose application has to work through a hard problem, write code, operate in several languages, handle a very long input, give honest answers, or process images is asking for the strengths that Anthropic names for its current Claude models. Those strengths are reasoning, coding, multilingual tasks, long-context handling, honesty, and image processing. The models in question are the latest ones offered through the Claude API: Claude Haiku 5.5, Claude Sonnet 5.6, Claude Opus 5.6 and Claude Fable 5.2.